**Prerequisites for Claude Code on Google Cloud's Agent Platform in GitLab CI/CD**

The Agent Platform job for Claude Code GitLab CI/CD, a beta integration maintained by GitLab, authenticates to Google Cloud through Workload Identity Federation (WIF). Three things must exist before the job can run. Google Cloud's Agent Platform API has to be enabled in your GCP project. WIF has to be configured to trust GitLab OIDC (OpenID Connect), the tokens GitLab mints for CI jobs. A service account with Google Cloud's Agent Platform permissions must also be available, because the job impersonates that account.